An engineering manager, Sofia, oversees three teams. One calls Claude directly, one works in Amazon's cloud, and one works in Google's. On reading about Anthropic's new features for long-running agents, she asks which of her teams could try them.

All three could. At their launch on September 29, 2025, context editing and the memory tool were available on the Claude Developer Platform natively, in Amazon Bedrock, and in Google Cloud's Vertex AI. Context editing automatically clears stale tool calls and results near token limits, and the memory tool lets Claude store information in files outside the context window.

The release stage at launch was public beta, which Sofia should note in her planning. To get started, Anthropic pointed developers to the documentation for context editing and the memory tool, and to its cookbook.